A site reliability engineer, Dmitri, set a session cap on his team's HTTP MCP server and aimed 50 sessions at it. The load summary shows no call errors, and he wonders whether the cap was ever hit.

He is looking in the wrong place. In an MCP Inspector load run with `--load-connections`, a connection that fails to open is not a call error. The run continues on the connections that opened, and the failures are never counted in `errors` or `errorRate`. They appear in the summary's `connections` block:

```json
"connections": {
  "requested": 50,
  "opened": 48,
  "failed": 2,
  "connectMs": { "min": 8.2, "mean": 21.7, "p50": 19.4, "p90": 33.0, "p95": 38.1, "p99": 41.8, "p999": 41.8, "max": 41.8 },
  "errorMessages": [{ "message": "Too many sessions", "count": 2 }]
}
```

In this example, 48 of the 50 requested connections opened and carried the run. `failed` counts the two refusals, and `errorMessages` gives the server's reason along with how often it occurred.